**Q: Explain fallback credit to me like I've never seen it. What problem does it solve, and how?**

It stops you from paying to cache one conversation twice. When a Claude model refuses a Messages API request and you resend it to another model, that model would normally have to cache the conversation again. With fallback credit, the refusal hands you a token. Put that token on the retry, and the retry is billed as though the second model had carried the conversation from the beginning. The feature is in beta, so both the original request and the retry need the `fallback-credit-2026-07-01` beta. Some refusals come without a token, and those retries get no credit.